A plugin author upgrades Claude Code and finds that a test which used to pass now fails, though she changed nothing. She also has a hook that prints text containing `<system-reminder>` tags and wonders how that text reaches Claude.

Both trace to Claude Code 2.1.292. It changed `claude plugin test` so that two situations fail the test instead of passing silently: a failed `expect` inside a hook the test registered, and a stub answer the engine refuses. Her test may have had one of these problems all along, so she checks the `expect` calls inside her registered hooks and the stub answers she supplies.

The release also improved hook output handling. Any `<system-reminder>` tags written in a hook's output are escaped before they reach Claude, so Claude receives them in escaped form.